Marguerite copies an address from her browser while viewing a subfolder of her team's GitHub repository, pastes it into her marketplace check, and gets a 400 back.

Validate Plugin Marketplace Repository (`POST /v1/organizations/plugin_marketplaces/validate_repository`, Plugins API, Claude Enterprise organizations only) requires the body parameter `repository_url`: the `https://` URL of a public repository on github.com that holds the marketplace. The endpoint returns a 400 when the URL:

- is longer than 2,048 characters,
- uses another host or scheme,
- has a port other than 443 or 80,
- contains credentials,
- does not name exactly `owner/repo`.

A trailing `.git` or `/` is accepted. Her pasted address had extra path segments after the repository name, so she cuts it to `https://github.com/example-org/example-marketplace`. A well-formed URL for a private or missing repository gets a report with `valid: false` instead of a 400.